**Q: The report I want isn't in the catalog tables of the tres-report-create skill. I assume that means TRES Finance doesn't offer it?**

Not necessarily. The skill, which belongs to the TRES Finance plugin for Claude Code, treats the `availableReportTypes` query as the source of truth: it lists every report your organization supports, including ones the skill's tables lack.

```graphql
query { availableReportTypes { name exportType entitiesType llmDescription } }
```

When a requested report has no row in the tables, Step 1b of the skill tells Claude not to guess. Claude is instead to work out how to trigger the report from the live GraphQL schema, using the introspection tools of the tres-mcp MCP server.